Cowork is the part of the Claude desktop app built for longer agentic work. In the Linux version of the app (beta), Cowork carries out those tasks inside a virtual machine, which the desktop app hosts using QEMU and KVM. This setup depends on hardware virtualization being enabled in the machine's firmware settings. When it is turned off, Cowork shows the message "Cowork requires hardware virtualization (KVM)".